**My Claude API calls at the office come back with "Access restricted by network policy. Contact IT Administrator." Did my key break?**

That message points to your network's allowlist. It comes from Tenant Restrictions, a feature for Enterprise plans and Console organizations that lets IT administrators limit a corporate network to approved Claude organizations. When a user's organization isn't on the allowlist, the request fails with a 403 status and this body:

```json
{
"type": "error",
"error": {
"type": "permission_error",
"message": "Access restricted by network policy. Contact IT Administrator.",
"error_code": "tenant_restriction_violation"
}
}
```

The error type is `permission_error`, and the code `tenant_restriction_violation` identifies the cause. The organization you are authenticating as isn't listed in the `anthropic-allowed-org-ids` header your proxy sends, so your IT administrator is the person to contact.